Logging in the proxy of a Claude Enterprise MCP tunnel stack runs at `info` unless the configuration says otherwise. An operator can pick `debug`, `warn` or `error` in its place, which makes four accepted values in total. The choice is made in the `mcp-proxy` configuration with the `log_level` field, and on a running install the change must be applied after the edit.

```yaml
log_level: debug
```